On-call engineer Sasha has been typing line-drawing characters by hand to frame alerts in a Claude Code terminal panel, with light frames for routine notes and heavy ones for outages. The strings are tedious to maintain.

Her panel is drawn by a Claude Code mod, a plugin whose `ui.render` hook returns a tree of elements, so a `Box` element can draw the frame through its `borderStyle` prop. In the terminal, four of the names give these results:

- `'single'`: thin lines with square corners, top edge `┌──┐`
- `'round'`: thin lines with rounded corners, top edge `╭──╮`
- `'double'`: double lines, top edge `╔══╗`
- `'bold'`: thick lines, top edge `┏━━┓`

Sasha sets `borderStyle: 'single'` on routine notes and `borderStyle: 'bold'` on outages. The spelling must be exact, because an unrecognized name leaves the `Box` with no border.